**Two routes to the same tunneled hostname, at equal maturity**

A hostname such as `docs.<your-tunnel-domain>` becomes reachable from two places on the Claude API once its tunnel has an active CA certificate and a connected tunnel stack. Choosing between them changes neither the release stage nor the model coverage: both are research preview, and both span all models. One route is Claude Managed Agents and the other is the Messages API. Together they make up the API support for MCP tunnels on Claude Platform, which expose private Model Context Protocol servers to a workspace.